**Q: "Client assertion" is new to me. Do I only need one when exchanging a code with Claude Platform OAuth, and does my app sign it?**

A client assertion is a short-lived JWT that your back end sends to authenticate your OAuth app. Your identity provider, the signing service in your own infrastructure, signs it; the app doesn't. Claude Platform OAuth (beta) uses this JWT client authentication (RFC 7523) at three endpoints: pushed authorization request (PAR), token, and revocation.

Include these fields in each `POST` body:

```json
{
  "client_id": "YOUR_CLIENT_ID",
  "client_assertion_type": "urn:ietf:params:oauth:client-assertion-type:jwt-bearer",
  "client_assertion": "JWT_FROM_YOUR_IDENTITY_PROVIDER"
}
```

Credentials in a URL query string are rejected. A confidential client may send `client_secret` in the body in place of the two assertion fields.